**`tunnel-gateway`: add the intercepting proxy's CA or not?**

That depends on whether your Claude Enterprise MCP tunnel install uses a setup token. The `tunnel-gateway` image runs two things, the setup component and `mcp-proxy` (the stack's own proxy, separate from your network's forward proxy).

- **With a setup token:** add the CA, whether you exempt the tunnel client or inspect all connections.
- **With your own certificates and no setup token:** don't add it under either choice.

A running install whose CA was created by the setup component stays in the first group even after the token is revoked. Keep the builds to the minimum your inspection choice requires, because an image that trusts the forward proxy's CA lets that proxy read tokens.